To confine Claude to Slack channels that carry no protected health information (PHI), an Owner of a Claude organization on the Enterprise plan starts with Claude off everywhere. The Owner then resets any workspace or channel with its own setting, enables Claude in each channel approved as PHI-free, disables direct messages, and blocks channel names that suggest PHI. The workspace and channel controls sit under **Claude's access** on the **Channels** tab, and all of it is done on the Claude Tag settings page, `claude.ai/admin-settings/claude-tag`.